# Code review: a script that lists workspace service accounts

A teammate submitted this shell command for the Claude API's beta organization endpoint List Service Account Workspace Members, intending to fetch every service account in a workspace at once:

```bash
curl "https://api.anthropic.com/v1/organizations/workspaces/$WORKSPACE_ID/service_accounts?limit=500" \
    -H 'anthropic-version: 2026-10-21' \
    -H "Authorization: Bearer $ADMIN_API_KEY"
```

**Path: approved.** The endpoint takes exactly one path parameter, the string `workspace_id`, and `$WORKSPACE_ID` supplies it in the right place.

**Credential: change required.** `$ADMIN_API_KEY` holds an Admin API key, which this endpoint does not accept. Use an OAuth access token with the `org:admin` scope. Running `ant auth login --scope org:admin` provides one, and so does a workload identity federation (WIF) rule.

**`limit=500`: change required.** The largest allowed page size is 100 and the smallest is 1. Omitting the parameter gives 20 results per page.

**Single request: change required.** One call cannot be assumed to return everything. Read `next_page` from each response and, while it is not null, send its value as the `page` query parameter of the next request. The cursor is opaque, so the script should neither parse it nor build one.

**Headers: approved.** `anthropic-version` is an optional string and can stay. `anthropic-beta`, an array of AnthropicBeta values, is also optional.

The corrected first request, with the OAuth token in `$ANTHROPIC_API_KEY`:

```bash
curl "https://api.anthropic.com/v1/organizations/workspaces/$WORKSPACE_ID/service_accounts?limit=100" \
    -H 'anthropic-version: 2026-10-21' \
    -H "Authorization: Bearer $ANTHROPIC_API_KEY"
```